**`input_tokens` and the two cache counts**

`input_tokens` in the `usage` object of the Claude Messages API is one of three numbers that make up a request's input. The others are `cache_creation_input_tokens`, the input tokens used to create a cache entry, and `cache_read_input_tokens`, the input tokens read from the cache. Total input tokens are the sum of all three. A response with values of 50, 1,000 and 4,000 in those fields describes a request with 5,050 input tokens in total.